**Q: Cheat sheet, please. Which effort level for which kind of job on Claude Fable 5.2?**

Effort controls how much Claude Fable 5.2 thinks, how many tool calls it makes, and how much time and how many tokens a turn takes. The three everyday levels map to workloads this way:

- `low` fits quick back-and-forth, well-specified tasks, and high-volume workloads.
- `medium` fits chat, interactive coding, and everyday knowledge work.
- `high` fits research, hard coding, agentic work, and long unattended runs. It is the default on the Claude API, and its turns take noticeably longer than turns at `medium`.

Confirm your choice against your own evals. If you run agentic work at `low` or `medium`, add system prompt text telling the model to finish the whole task, because it is more likely to stop early at those levels.